**Building in-house Claude expertise at a nonprofit**

A nonprofit that has scaled Claude and wants expertise among its own staff runs train the trainer programs internally, with support from the self-paced Claude train the trainer course. At the same stage, it looks for additional functions in the organization that are interested in taking up Claude. Both activities make up Phase 4, Expansion, in the Claude for nonprofits admin guide.